**Need the exact `multiagent` value for a closed team in Claude Managed Agents (Python): known agents only, nothing inline.**

Use type `multiagent_20261001`, list the permitted agents under `predefined_agents`, and disable `inline_agents`. Do it in both blocks, because `subagents` (delegated threads) and `workflows` (workflow runs, for work with many pieces) are configured separately. Here `reviewer` and `test_writer` are agents already returned by `client.beta.agents.create`:

```python
multiagent={"type": "multiagent_20261001",
            "subagents": {"type": "enabled",
                          "predefined_agents": [reviewer.id, test_writer.id, {"type": "self"}],
                          "inline_agents": {"type": "disabled"}},
            "workflows": {"type": "enabled",
                          "predefined_agents": [reviewer.id],
                          "inline_agents": {"type": "disabled"}}}
```

Pass this argument when you create the lead agent. The `{"type": "self"}` entry allows the lead to spawn a copy of itself. Managed Agents is in beta; the SDK sends the `managed-agents-2026-04-01` header automatically, and multiagent needs no additional header.